`shlex.split` is the first step of `validate_command`, Anthropic's example Python check on commands requested through the Claude API bash tool. It turns the command into tokens, and a command that is empty or cannot be parsed is refused. The tokens are then tested against two sets:

```python
ALLOWED_COMMANDS = {"ls", "cat", "echo", "pwd", "grep", "find", "wc", "head", "tail"}
SHELL_OPERATORS = {"&&", "||", "|", ";", "&", ">", "<", ">>"}
```

The first token must be in `ALLOWED_COMMANDS`. No later token may be in `SHELL_OPERATORS` or begin with `$` or a backtick. This is not an enforcement boundary: in `cat data.txt|grep x`, `data.txt|grep` remains a single token and the pipe goes unnoticed.